A developer at a community theater wants Claude to log production notes. Each must carry text and an author with name and email, while urgency and visibility can be omitted.

A tool's `input_schema` on the Claude API describes the input that Claude should send. The `save_note` tool in the Claude Cookbook's Python recipe on Pydantic and tool use (April 12, 2024, using `claude-opus-5-5`) has this shape, with field descriptions trimmed:

```python
input_schema = {
    "type": "object",
    "properties": {
        "note": {"type": "string"},
        "author": {
            "type": "object",
            "properties": {
                "name": {"type": "string"},
                "email": {"type": "string", "format": "email"},
            },
            "required": ["name", "email"],
        },
        "priority": {"type": "integer", "minimum": 1, "maximum": 5, "default": 3},
        "is_public": {"type": "boolean", "default": False},
    },
    "required": ["note", "author"],
}
```

There are two `required` lists. The nested one demands both author fields, and the top-level one demands only `note` and `author`, leaving `priority` and `is_public` optional.